Running computer use (desktop control by screenshot, mouse, and keyboard) on Claude Opus 4.5, Opus 4.6, Opus 4.7, or Sonnet 4.6 takes an extra step, because support on these models is in beta. They work only with the earlier `computer_20251124` version of the tool, so each Messages API request has to carry a beta header, a value that unlocks experimental features. The one to send is `computer-use-2025-11-24`.